The built-in GitHub connector joined `managedMcpServers` for third-party (3P) deployments in Claude Desktop v1.25927.0 (2026-08-04). An administrator enables it by setting `server` to `github` and supplying the client ID of their own GitHub OAuth app, which must have the device flow enabled. Three subfields tune it: `host` points it at a GitHub Enterprise Server instance, `toolsets` chooses which toolsets load, and `readOnly` offers read tools only. It can also be configured from the Setup window.